**Who to ask when you want agents on your own cluster**

A developer at a furniture maker has a Kubernetes cluster with spare capacity and wants the company's cut-list planning agent to run there. She has been looking for a setting to switch on and hasn't found one.

What fits is self-hosted Claude Managed Agents, and access to it is by request: she contacts her Anthropic account team.

It is worth asking colleagues one question first. If she belongs to a Claude Console organization that already has access, her route is to sign in to the Claude Console at https://platform.claude.com and switch to that organization. In her case, the company's engineering organization turns out to have access and she is a member, so she signs in and switches to it. A contractor on the project, who belongs to no such organization, would request access by contacting his Anthropic account team.